An issue triage agent starts cheaply, then raises effort and gains a tool later in the session. Both changes break the prompt cache, and its developer wonders when to make them. On the Claude API, the measured answer for Claude Sonnet 5 is the first request after the first compaction, the point where long context gets summarized.

Anthropic's August 24, 2026 test used Claude Sonnet 5 with the 5-minute cache, five sessions per arm. Switching from low to default effort and adding one tool cost $0.95 per session at requests 12 and 17. Made together just after compaction, they cost $0.75. Default effort throughout with no changes cost $0.81. The $0.75 undercuts $0.81 because of its early low-effort requests and second compactions in two no-change sessions, not caching. The developer should hold both changes until that boundary.